**New to Claude Code on Windows here. I put `SystemDrive` in the `env` block of my project settings and nothing happens. Did I get the format wrong?**

The cause is probably where you put it. Claude Code 2.1.285 changed Windows behavior so that the `env` of project settings and local settings can no longer set `ALLUSERSPROFILE`, `SystemDrive`, or the `CommonProgramFiles` variables. `env` is the part of Claude Code's settings that sets environment variables. For these particular variables, move the entry to your user settings or to managed settings, which is where the 2.1.285 changelog says to set them.